A customer of Nadia's marketing tool writes in asking when his access will return and whether proving his identity would speed things up. Nadia checks his Claude API user profile and finds an entry with `type: "ban"` in `enforcement_actions`, the beta array of open enforcement actions (absent under `user-profiles-2026-09-04` and earlier beta headers).

A ban means Anthropic has stopped serving the end user where the ban applies and does not plan to serve them there again. Two of its fields never vary:

```json
{ "type": "ban", "action": null, "expires_at": null }
```

`action` is always `null` because the end user cannot clear a ban, and `expires_at` is always `null` because a ban has no end date. Nadia has neither a date nor an identity check to offer him. The entry also carries `id`, `opened_at` and `reason`.